**Automating the evaluation of an Agent Skill**

Testing an Agent Skill by hand means executing each test case, marking every assertion about the output as PASS or FAIL, rolling the grades up into benchmark statistics, and laying out the results so a person can review them. Much of that sequence can be automated by another Skill. It is found in the `anthropics/skills` repository on GitHub, at https://github.com/anthropics/skills/tree/main/skills/skill-creator, and its name is `skill-creator`.